**`ccr_agent_updated` and `ccr_agent_deleted`**

`ccr_agent_updated` is recorded in the Activity Feed when a Claude Tag setting changes on a Slack channel or Slack workspace. `ccr_agent_deleted` is recorded when the channel or workspace is removed. Both put the agent ID, the `cagt_`-prefixed identifier the feed uses for a channel or workspace, in `agent_id`, the same field that `ccr_agent_created` uses at setup.